Computer Use, Anthropic's collection of tools for interacting with a desktop computer environment, gives Claude three broad abilities. First, Claude can access websites and browse the internet. Second, it can interact with desktop applications. Third, it can perform tasks that require navigating a visual interface. The web, desktop software and on-screen interfaces are therefore all within reach when Claude has these tools.